An engineer reading the proxy log during a first test of a Claude Enterprise MCP tunnel may notice an early `request completed` entry that isn't a success. Timing decides whether it matters. MCP servers behind a tunnel must require OAuth, and the member who runs the test signs in by clicking **Connect** on the connector in claude.ai. If the `mcp-proxy` entry predates that sign-in and its `status` field, which holds the MCP server's response, reads `401`, the entry is normal.